After a music-lesson marketplace retired its early link between Claude and the teacher calendar, a developer lists what is left behind. The link had run in two places, a Kubernetes cluster and a Docker Compose host.

The final step in replacing a Claude Enterprise MCP tunnel marked "This is a beta tunnel" comes after archiving: delete the credentials of each old install. On Helm, that means the old install's Secret, which by default is `mcp-tunnel` in the `mcp-tunnel` namespace. On Docker Compose, it means the old install's `data/` directory, deleted by its full path.

Before running anything, the developer reads each command for the string `mcp-tunnel-3`. That name belongs to the replacement install, and none of these deletion commands may contain it.